A community choir rehearses online through its own website. The director wants singers to see everyone during warm-ups and then switch layouts when she starts teaching a part, and the site's developer would like to trigger the switch from code.

According to the Embed Meetings guide in the Zoom plugin, kept in Anthropic's knowledge-work-plugins repository on GitHub, the meeting view can be changed programmatically with `client.changeView()`. The `client` is the Zoom Meeting SDK object made by `ZoomMtgEmbedded.createClient()` for Component View, which embeds a meeting in an element of the page. The method accepts one of three values: `'speaker'`, `'gallery'` or `'ribbon'`.

```javascript
client.changeView('gallery');  // 'speaker' | 'gallery' | 'ribbon'
```

The developer can call it with `'gallery'` for warm-ups and later with `'speaker'` when the teaching begins.